**Is there a rundown of how Claude Sonnet 5.6 differs from the model I'm on?**

*We're still on Claude Sonnet 4.6 with the Messages API. I assumed the "What's new" page would list everything that's different for us. Right?*

Its baseline is a different model. "What's new in Claude Sonnet 5.6" (https://platform.claude.com/docs/en/models/sonnet-5-6/whats-new-sonnet-5-6) describes what changed compared with Claude Sonnet 5.5, so it's the direct comparison for people running that version.

Coming from Claude Sonnet 4.6, you have more steps than a Claude Sonnet 5.5 user. Open the migration guide at https://platform.claude.com/docs/en/models/sonnet-5-6/migration-guide and choose your model under **Migrating from**. The largest difference for you is that Claude Sonnet 5.6 always thinks, even when a request doesn't ask it to. Thinking budgets, sampling parameters such as `temperature`, and forced tool use also return errors.